**Conflicts that reject a browser-enabled request**

Pointing a `tool_choice` of type `tool` at `navigate`, at another member tool, or at `browser` fails when Claude has the browser toolset. Naming one of your own tools `browser` also fails, as does declaring the toolset twice in `tools`. Including the beta header `fine-grained-tool-streaming-2025-05-14` has the same outcome. Each of these produces an `invalid_request_error` from the Claude API, because client toolsets don't support them and the browser use tool, `browser_toolset_20260801`, is a client toolset.